**When Claude writes more or less than you wanted**

You hoped for a brief summary and received far more text, or you wanted a thorough treatment and got only a little. In both cases Claude was estimating an appropriate size without being told one. A prompt can cap the answer with "Keep this under 100 words," fix its shape with "Give me a two-paragraph summary," or remove the limit with "I need a comprehensive analysis—length isn't a concern." Each of these is an explicit length instruction, the recommended fix for responses that run too long or too short.